Priya leads a four-person backend team and was about to save the same pull request review prompt three times: one copy for nightly runs, one for the deploy script, and one for newly opened PRs. She worried the copies would drift apart.

One copy is enough. A cloud scheduled task in Claude Code, the research preview feature formerly called a routine, can have one or more triggers attached, and it can combine them. Priya saves the prompt, repositories, and connectors once as a PR review task. She attaches a Schedule trigger for the nightly run, an API trigger so the deploy script can send an HTTP POST with a bearer token to the task's endpoint, and a GitHub trigger that reacts to new PRs. Any of the three starts the same task.